To scale all spend that a Claude apps gateway meters by one factor, an operator sets a single number in `gateway.yaml`. A factor of `0.85` charges 85% of the price, and it reaches list-priced amounts and amounts from override rows alike. Valid factors are above 0 and no higher than 10, and leaving it out means `1`. Factors over 1 mark prices up and call for Claude Code v2.1.271 or newer on all gateway replicas. The field is `multiplier`, inside the `pricing` block.